**Quick reference, please: feature and module names for Google Cloud and Microsoft Foundry in Anthropic's Rust crate.**

The Anthropic Rust SDK (in beta) has two Google Cloud clients and one for Foundry. Enable the Cargo feature with `cargo add anthropic --features <feature>`, then import the matching module from `anthropic::platforms`:

| Platform | Feature | Module |
| --- | --- | --- |
| Claude Models on Google Cloud (Google managed) | `vertex` | `vertex` |
| Claude Models on Google Cloud (Anthropic managed) | `google-cloud` | `google_cloud` |
| Microsoft Foundry | `foundry` | `foundry` |

Watch the spelling for the Anthropic-managed option: the feature name has a hyphen, while the module name has an underscore.